**Q: I've written HMAC checks for plenty of webhook providers. Any reason not to write my own for Managed Agents webhooks?**

Use the SDK method `client.beta.webhooks.unwrap()` and skip the hand-rolled version. One call does three jobs: it verifies the delivery's signature, it rejects payloads more than about 5 minutes old, and it returns the parsed event. In Python with Flask:

```python
event = client.beta.webhooks.unwrap(
    request.get_data(as_text=True),
    headers=dict(request.headers),
)
```

Pass the request headers through untouched, so that `webhook-id`, `webhook-timestamp` and `webhook-signature` reach the method as Anthropic sent them. The age check means that a saved payload replayed well after delivery is rejected, which is worth remembering when you test. In other languages, look for the SDK's `beta.webhooks.unwrap` binding.